**Isn't citations a request-level flag?**

*I figured I'd enable citations once on `MessageCreateParams` and every attached document would be covered. I'm on the C# SDK for Claude.*

The setting sits one level down, on the document block. Citations let Claude's answer point back to passages in the material you supplied, and the Claude API C# SDK turns them on per document. Each `DocumentBlockParam` gets its own `Citations = new CitationsConfigParam { Enabled = true }`:

```csharp
new DocumentBlockParam
{
    Source = new PlainTextSource("Returns are accepted within 30 days."),
    Title = "Return Policy",
    Citations = new CitationsConfigParam { Enabled = true },
},
```

Put that block in the user message's `List<ContentBlockParam>`. The citations then come back in the `Citations` property of the response's `TextBlock` objects, which is null for a block that cites nothing.